**Q: My stdio connection to an MCP server died and I brought it back up. Won't the server remember what I was subscribed to and resume sending notifications?**

It won't, because the server holds no subscription state across reconnections. The Model Context Protocol (MCP) specification version 2026-07-28 says that when a stdio connection is terminated and then re-established, the client MUST re-send `subscriptions/listen`, the request that opens a notification stream, to re-establish its subscriptions. A client that had one subscription for tools-list changes and another for resource updates therefore has to request those notifications again on the new connection.